Before an investment committee meeting, a private equity associate notices that a draft lists only threats inside the company and says nothing about interest rates or cash. The Task 1 (Company Research) template of the initiating-coverage skill in Anthropic's financial-services repository guards against that gap by splitting Risk Assessment into four groups with set counts:

```
Company-Specific Risks:
[4-6 risks with descriptions]

Industry/Market Risks:
[3-4 risks with descriptions]

Financial Risks:
[2-3 risks with descriptions]

Macroeconomic Risks:
[2-3 risks with descriptions]
```

Company-specific risks form the largest group, at 4-6. Industry and market risks number 3-4, while financial and macroeconomic risks number 2-3 each. Every risk carries a description, which the skill sets at 50-100 words. Interest rate sensitivity falls under macroeconomic risks and cash burn under financial risks.